**Q: I know the employment-legal plugin's table says California final pay is due on the last day. Does its New York row say the same thing?**

No. In the jurisdiction table of the cold-start-interview skill, part of the employment-legal plugin in Anthropic's claude-for-legal repository, the New York row puts final pay on the next regular payday. That row lists two further special rules: pay transparency in job postings, and a note that NYC has separate rules.

Escalation differs as well. For New York, the table auto-escalates executive hires, and the stated reason is pay transparency. The California row instead auto-escalates any termination and any restrictive covenant.